Looking up a ban that has ended on a Claude API user profile turns up nothing in the profile's action list, because only open actions appear. That absence is expected following `user_profile.enforcement_action_resolved`, an organization webhooks beta event whose delivery isn't live. While an action is open, you can read its `id`, its `reason`, whether its `type` is `ban` or `restriction`, its `opened_at` time, and its `expires_at` time or `null`, all in `enforcement_actions`.